**Beta header only on the first batch, or on follow-ups too?**

*My first Claude Message Batch goes out with the resumption beta header. The follow-up batch already has a token in it, so I was going to create that one through the SDK's regular batch methods. Fine?*

Send the header both times. Resumable Messages, the feature that lets a paused turn continue from a token, is in beta, and each Message Batch that uses it must be created with this beta header value:

```
resumption-2026-10-08
```

That covers the batch that starts the turn and every later batch that resumes it. Carrying a token doesn't exempt a batch from the requirement. If you work through the SDK, create all of these batches with the beta batch methods instead of the regular ones.